**What the `imap_uid` column enables**

The `imap_uid` column of the `emails` table holds the UID, or message identifier, from the IMAP mail server. It comes from the `add-imap-uid.sql` migration in the email-agent demo of the anthropics/claude-agent-sdk-demos repository. Its purpose is to enable direct IMAP operations, such as star, archive and mark as read, without searching for the message first. Emails that existed before the migration have `NULL` in this column.